# Four questions teams ask before scripting WIF on Claude Platform

**What can the Admin API manage for Workload Identity Federation (WIF)?**
It creates and manages three kinds of WIF resource: service accounts, federation issuers and federation rules. The endpoints sit under `/v1/organizations`, the same path prefix as the rest of the Admin API. Teams call them instead of clicking through the Claude Console when they want federation settings kept in infrastructure as code, provisioned from CI, or reproduced across several organizations.

**Which credential do the requests carry?**
Each request needs an OAuth bearer token with the `org:admin` scope. Anthropic grants that scope only to users and service accounts that hold the admin role.

**Can I limit such a token to one workspace?**
Not on these endpoints. The `org:admin` scope opens the whole organization, and the WIF endpoints ignore any workspace binding.

**If my script works from my laptop, will it work unchanged in CI?**
Not necessarily, because the two environments obtain tokens in different ways and the permissions differ. A token from your own interactive login acts as you, a user. A federated token, which a workload receives in exchange for its identity token, acts as a service account and cannot perform every WIF Admin API operation.

One step always stays outside the pipeline. CI gets its access through a federation rule with `oauth_scope: org:admin` that targets a service account whose `organization_role` is `admin`, and a person has to create that rule in the Claude Console. Automation cannot bootstrap organization-admin access for itself, since granting it is meant to be a deliberate human action. A team that reproduces its configuration across three organizations performs this Console step three times, once for each organization.